**One-time and Custom frequencies for scheduled tasks**

One-time and Custom are two choices that Claude Code 2.1.334 (December 1, 2026) added to the frequency menu of the New scheduled task dialog in Claude Code on the web. They let a cloud Claude Code task run once or on a cron schedule. The release also changed cloud scheduled tasks set up manually on claude.ai/code without a repository: most new ones became Claude Code tasks that open there instead of Chat tasks.